A product manager at a wearables company must brief the legal team on whether competitors' patents could stop a launch, and she wants to know what to gather first. The `fto-triage` skill in Anthropic's ip-legal plugin (claude-for-legal repository) opens its freedom-to-operate triage with five intake questions, asked in a single batch:

1. The product, process or feature, described by its technical essence and not the marketing pitch.
2. Technical detail, such as architectural diagrams, claim-relevant specs, a public product page or a spec document.
3. Jurisdictions.
4. Known patents: a competitor's portfolio, a known SEP (standards-essential patent) pool, an NPE letter, or something an engineer mentioned.
5. Timing relative to launch.

Claude then waits for the answer. The skill notes that more detail makes the triage more real. The result is still a first look and not a freedom-to-operate opinion.